**Q: I cloned Zoom's CRM-Sample, and the README mentions `.env.example`, but I can't find that file anywhere. Did I miss a step?**

Look for `.env.sample` instead. The partner-built Zoom plugin for Claude, in the anthropics/knowledge-work-plugins repository, recorded this exact mismatch when it reviewed https://github.com/zoom/CRM-Sample. According to its phone skill reference, `crm-sample-validation.md`, the sample's README referenced `.env.example`, while the file that the repository actually provided was named `.env.sample`. The review counts it among the contradictions and drift issues it found. The environment keys that the review observed in the sample were `ZOOM_CLIENT_ID`, `ZOOM_CLIENT_SECRET`, `NEXTAUTH_URL` and `NEXTAUTH_SECRET`.